# The three phases of How We Claude Code, compared

Anthropic's How We Claude Code workshop (repository anthropics/cwc-workshops) has three phase folders. They differ in which app they concern, what they produce, and the form in which they ship.

| | Phase 1 | Phase 2 | Phase 3 |
|---|---|---|---|
| Folder | `phase-1-exploration/` | `phase-2-planning/` | `phase-3-verify/` |
| App | Bill-splitting app | Bill-splitting app from the phase 1 spec | Separate todo app |
| Result | Product spec | Four visual design directions | Vite + React app |
| Ships as | Prompt only | Prompt only | Fully built artifact |

**Which app.** Phase 1 is an interview-driven brainstorm whose result is a product spec for a no-account, link-based app for splitting bills. Phase 2 continues from that spec. Phase 3 does not implement it. The third phase is a separate todo app written with Vite and React, and what it demonstrates is a verifiable component architecture.

**What comes out.** Where phase 1 yields one written spec, phase 2 yields four divergent visual design directions for it. Each direction is rendered as static HTML mockups so that the four can be compared side by side.

**How it ships.** The folders for the first two phases each contain a `PROMPT.MD` file, and those phases are prompts only. To get the spec and the design explorations, users run the prompts themselves. Only phase 3 arrives fully built.